# Design note: a membership timeline built on Compliance API activities

This note selects the activity types that a membership timeline pulls from `GET /v1/compliance/activities` through the `activity_types[]` filter.

**Invite requests.** `end_user_invite_requested` is recorded when a non-admin member submits an invite request for a new organization member. The timeline labels it as a request.

**Domain claims.** A domain capture claim covers personal accounts on verified domains, and `domain_claim_initiated` marks its start. A pending claim has a migration deadline, which Anthropic staff or an automated process can move later or earlier. Each move appears as `domain_claim_deadline_updated`, so the timeline must not treat the first deadline as fixed. If the pending claim is cancelled before it takes effect, `domain_claim_cancelled` is recorded, and the personal accounts on the claimed domains will no longer be migrated or deactivated at the deadline.

**Groups.** `group_created` and `group_deleted` can come from an RBAC (role-based access control) admin or from SCIM provisioning, so the timeline does not assume an admin acted by hand. One `group_member_added` activity can stand for one member or several.

**Failures.** `group_member_addition_failed` is shown as "failed, possibly partial." Some of the requested members may already have been added when the request failed, so the timeline does not treat the group as unchanged.

**Reads.** `group_list_viewed` (an admin viewed the list of RBAC groups) and `group_member_list_viewed` (an admin viewed an RBAC group's members) are excluded by default because they describe viewing, not changes. A toggle adds them.